A vendor handed Leila a packaged tool server, and she has been unpacking it herself and copying its settings into her Claude Code plugin. Claude Code can do the unpacking when the plugin manifest's `mcpServers` key points at an MCP (Model Context Protocol) bundle.

With a bundle path in `.claude-plugin/plugin.json`, Claude Code extracts the bundle into `mcpb/` under the plugins root and reads its server config:

```json
{
  "mcpServers": "./bundle.mcpb"
}
```

If the vendor hosts the file, she can supply a URL such as `"https://example.com/server.mcpb"` instead. Claude Code then downloads the bundle before extracting and reading it the same way.

The extension matters in both cases. A bundle path or URL has to end in `.mcpb` or `.dxt`, and any other extension fails validation, so a link ending in `.zip` won't be accepted.